A trivia-game maker is shelving its Claude-powered question writer, may revive it later, and wants Anthropic's access to its S3 bucket closed while the bucket stays.

For an Enterprise Frontier Safeguards (EFS) customer-held bucket on Claude Platform, the developer reads "Stop using your bucket" in Anthropic's documentation, then removes only the seven roles and their policies:

```bash
AWS_REGION=us-east-1 terraform destroy "-target=aws_iam_role.anthropic" \
  "-target=aws_iam_role.transcripts_and_review" \
  -var "bucket_name=<bucket name>" -var "organization_id=<organization id>" \
  -var "region=us-east-1"
```

The region and values must match the original apply, including `user_profile_id` if it was passed. Terraform's `-target` warnings are expected.

The bucket, its lifecycle rules and the key all remain. Transcripts and review files keep expiring, while retained data stays until the company deletes it. Running `terraform apply` later with the same values creates the roles again.